Sofia works on a shared Linux server where a shell profile she has no control over still exports `CLAUDE_CODE_USE_VERTEX`. The value is stale, and she wants Claude Code to disregard it when selecting a provider.

A Claude Code settings file has no way to remove a variable; it can only set one. The technique that works is assigning an empty string in the `env` block, for example in her `~/.claude/settings.json`:

```json
{
  "env": {
    "CLAUDE_CODE_USE_VERTEX": ""
  }
}
```

For provider selection, Claude Code regards the empty value as if the variable were unset. Sofia notes one side effect: the variable has not really vanished. Subprocesses that Claude Code starts still inherit `CLAUDE_CODE_USE_VERTEX`, now with an empty value.